Before a city council meeting, Andre, a neighborhood association volunteer, wants Claude to research how other towns have handled parking reform. His account recently merged chat and Claude Cowork into one conversation, and he can't tell where to start that kind of request now.

He's looking for Research, and unified Claude offers two ways to reach it. The first is to type this command in the message box:

```
/deep-research
```

The second is to click the **+** button below the message box and choose **Research**.

Ordinary web search is a separate matter: it has no toggle in unified Claude, because Claude searches when it helps. The unified experience is available on Pro, Max, and Ultra plans, and on Team and Enterprise plans where **Chat and Cowork unified** is turned on.